Recurring finance work such as board cycles and monthly reviews is where Claude pays off most, because consistency compounds and project memory grows richer with each pass. That is the view of Anthropic's Alice Fong, whose own setup is small: almost everything she does runs on Claude Cowork projects, Claude for Excel and the Google Suite Connector, with no elaborate stack. To finance teams on the fence, Fong suggests beginning with a document summary, pushing further from there, and asking Claude itself which surface fits when that is unclear.